A property-listing assistant started a slow photo-processing job several turns ago. The user just asked a question, Claude's reply came back empty, and the app discarded it. Now the photo job is done.

The job is an async tool call on the Claude Messages API: it was answered with `status: "running"` earlier, and its outcome is sent later as another `tool_result`. Because the empty response was left out of `messages`, the user's latest message is still last, and the new result goes into it.

A message can hold only one result for each call. This one contains nothing for the photo call, since the running result sits in an earlier message. The app simply adds the new `tool_result` block to the message and leaves its other blocks as they are. The same rule applies whether the new result is final or still running.